A team may want an automatic response whenever certain pull requests appear, as in Anthropic's example prompt: "Please flag PRs that touch the /auth-provider module. Any changes to this module need to be summarized and posted to #auth-changes." Subscribing a Claude Code automation to GitHub repository events does this, with each PR that matches the filters getting a new session. These are webhook routines. GitHub was the starting event source, and Anthropic stated on April 14, 2026 that more were planned.